**Changing the PO number on Claude Enterprise invoices**

*New PO number from finance, plus a new person who needs our Claude Enterprise invoices. Who can update this, and where?*

Both the purchase order (PO) number and the invoice recipients are edited in Organization settings > Billing. You need to be an Owner or a Primary Owner, or hold a custom role whose Billing permission is set to "Can manage". The edit affects invoices issued after you make it, not ones already sent.

If the fields show as read-only for you, ask an owner or your Anthropic account manager to make the change. One exception: Claude Enterprise plans billed through AWS Marketplace don't have these settings at all.